People in Ifeoma Khumalo's marketing channel keep pasting the same reminder at the start of every Slack request to Claude: use British spelling and cite the campaign folder. She would like Claude to get that guidance without anyone typing it.

A Claude Tag Bundle, a named set of access Claude can use in a Slack channel or workspace, can carry such guidance. When creating one through the beta endpoint `POST /v1/organizations/claude_tag/bundles`, her developer sets the optional `instructions` parameter:

```json
{
  "display_name": "Marketing",
  "instructions": "Use British spelling and cite the campaign folder."
}
```

The text is added to the instructions of every session that can use the Bundle, and it may be up to 10,000 bytes in UTF-8. A null or empty value means no instructions. A new Bundle is not attached to anything yet.